On-call engineer Dev wakes to three alerts from a clinic-booking app's Zoom integration: some calls return 401, others return 429, and event notifications have stopped arriving. He needs to know where to look first.

The `build-zoom-rest-api-app` skill, from the Zoom plugin in Anthropic's knowledge-work-plugins repository, says to start with the preflight checks in its 5-Minute Runbook, `RUNBOOK.md`. After that it routes each symptom to a specific document:

- A 401 Unauthorized goes to Authentication Flows, where he checks token expiry and scopes.
- A 429 Too Many Requests goes to Rate Limiting Strategy.
- Token or scope failures go to the Token + Scope Playbook.
- Webhooks not arriving go to the Webhook Server example.

Dev runs the runbook checks, then opens `concepts/authentication-flows.md` for the 401s, `concepts/rate-limiting-strategy.md` for the 429s and `examples/webhook-server.md` for the missing events.